**How do I deploy the diligence-grid managed agent, and which environment variables does it need?**

Export your API key and the connector URLs, then run the deploy script from the `diligence-grid` cookbook directory of anthropics/claude-for-legal:

```bash
export ANTHROPIC_API_KEY=sk-ant-...
export BOX_MCP_URL=...
export GDRIVE_MCP_URL=...
export IMANAGE_MCP_URL=...          # optional
export DEFINELY_MCP_URL=...         # optional
../../scripts/deploy-managed-agent.sh diligence-grid
```

`ANTHROPIC_API_KEY`, `BOX_MCP_URL` and `GDRIVE_MCP_URL` are the standard set. `IMANAGE_MCP_URL` is optional, and if you use it you must set the toolset default to enabled. `DEFINELY_MCP_URL` is also optional and serves clause-structure QA of the normalizer pass. The repository's cookbook README says the script uploads skills, creates leaf workers, and calls `POST /v1/agents` with the resolved config.